**Q: Am I right that under Anthropic's clinical-trial-protocol skill, dosing stops the moment a pregnancy is confirmed but follow-up carries on?**

That's right. The clinical-trial-protocol skill (anthropics/healthcare repository) has the study intervention discontinued immediately upon confirmation, with no further doses given. The pregnancy is then followed to its outcome, which may be live birth, miscarriage, elective termination, ectopic pregnancy or stillbirth. A pregnancy in a male participant's partner is also followed to outcome.

The outcome report notes complications and any birth defects. Information on the infant's health at birth is collected only if the participant consents. Where a pregnancy registry exists for the intervention, the participant is given information about it and encouraged to join, but participation is voluntary. These terms belong to a preliminary protocol, not medical advice.